One body of progress often has to be told in several ways: briefly for executives, in detail for engineers, and in customer-facing terms for people outside the company. Producing those versions is one of the stated uses of stakeholder-update, a skill in Anthropic's Product Management plugin. The same skill is also intended for weekly or monthly leadership status reports, for launch announcements and for escalating a risk or a blocker.